**Q: Can Claude Cowork operate my screen itself, and does that work with the desktop app closed?**

The feature is called computer use: Claude clicks, types and navigates your screen directly. It won't work with the app closed. Because it reaches your computer, the Claude Desktop app must be open on that machine, even when the session runs in the cloud. From web and mobile it also works through the desktop app.

Computer use is available on Pro, Max and Ultra plans. On Team and Enterprise plans it's in beta and rolling out to organizations gradually; there it doesn't work in tasks started with the "Cowork" option, and it works in the new Claude experience (chat and Cowork combined) once an owner turns it on.